**Q: I set up a new scheduled task in Claude Desktop this morning and it began in Auto mode without me picking that. Is something broken, or did our admin change a setting?**

Most likely neither. If your organization has the managed setting `autoModeEnabled` set to `true`, this is the behavior that Claude Desktop v19.56994.1 introduced on 2026-12-22. That release changed the setting so that, under `true`, new scheduled tasks start in Auto mode, and so do projects with a main chat. Your admin may have left the value alone while the app update changed what it does. The change was tied to the value `true`, so ask your administrator what `autoModeEnabled` is set to in the managed configuration.